The dangerous-rm permission prompt in Claude Code appears for a flagged `rm` command, and version 2.1.277 improved what it says. It now names the `rm` command that was flagged and suggests a guard of this form:

```
${VAR:?}
```

The purpose of naming the command and suggesting the guard is to let headless runs recover.